# Three spending settings in Linked billing, and which one to look at

With Linked billing (a beta feature of Claude Platform OAuth on the Claude API), a customer's Claude organization pays for the usage that a linked app bills to it. Three similarly named settings affect that spending.

| Setting | What it limits | Where it is set |
| --- | --- | --- |
| App's spend cap | What one app can bill the customer per month, in US dollars | Approval page or Linked platforms |
| Default spend cap | Each linked app lacking its own cap | Linked platforms, under **Default spend cap** |
| Monthly spend limit | All usage by the organization | Spend limits |

The approval page labels the app's cap a "monthly spend limit", which invites confusion with the organization-wide setting. They are separate, and an app's cap is allowed to exceed the organization's limit.

**To restrain one app,** use its own cap. The Console accepts whole dollars. The floor is $0 USD, which blocks every request, and a live app has no practical ceiling.

**To cover every app without its own cap,** an Admin or Billing member sets the default. It isn't shared out: each such app gets the full amount.

**To drop an app's cap,** click the app, **Edit spend cap**, then **Remove cap**. The default takes over, or the app is uncapped if there is no default.

**When requests are refused** with `linked_organization_spend_limit_reached`, the cause may be the app's cap, the organization's limit, or missing credit that can pay. The error doesn't distinguish them, and the app can't view the cap or its consumption, so the customer needs to check all three.